**Where does a note like "draft from last spring" belong in a cited document?**

A developer sending pre-split text to the Claude API may want to add a remark about the document without having citations point at the remark. Placed among the text blocks in `source`, the remark would become a chunk that Claude can cite. A custom content `document` block has a separate place for it, on the same level as `source`, `title` and the Python setting `"citations": {"enabled": True}`. That field, whose text is not cited from, is `context`.

```python
"title": "Garden club bylaws",
"context": "Draft from last spring",
"citations": {"enabled": True},
```